A retailer's litigation manager learns a former distributor is likely to sue, so employees need a notice to preserve documents. The same afternoon she also wants to know which open cases have deadlines approaching and which have gone quiet.

The litigation-legal plugin (GitHub repository anthropics/claude-for-legal) handles these with two commands:

```
/litigation-legal:legal-hold
/litigation-legal:portfolio-status
```

`/litigation-legal:legal-hold` issues or refreshes a legal hold, the preservation step taken when litigation is anticipated. It drafts the hold memo, updates the log, and schedules a refresh.

`/litigation-legal:portfolio-status` produces a rollup across the active portfolio: risk distribution, upcoming deadlines, and stale matters. The hold memo, like every output of the plugin, is a draft for attorney review.